**Priming the environment when a Claude Code session begins**

Setup work that should happen as a Claude Code session opens belongs in a hook, which is code that Claude Code runs deterministically at a defined moment. The event for that opening moment is SessionStart. It isn't limited to brand-new sessions, as it can also run after a conversation is compacted. When the setup is wanted on fresh starts alone, the `startup` source restricts the hook to them.